**Claude Code and version control**

*Q: A coworker told me Claude Code only reads and searches files, and that anything to do with version control is on me. Is that right? We keep everything in git.*

Your coworker is mistaken on that point. Claude Code supports git operations, so version control is something it can work with in a git project like yours. Searching and reading files on command is how Claude Code comes to understand a codebase, but that isn't the limit of what it integrates with. Alongside git operations for version control, Claude Code integrates with GitHub Actions for CI/CD and can connect to various platforms through MCP servers.